`--debug` answers the question of which HTTP headers an `ant` command really sends to the Claude API. It prints the exact request to stderr, so each header can be read by name and value. The exception is the API key, which is redacted. For `ant --debug beta:agents list`, the example trace includes these headers:

```text
Anthropic-Beta: managed-agents-2026-04-01
Anthropic-Version: 2026-10-21
Authorization: Bearer <REDACTED>
```